**Q: I've been writing Claude prompts for a while and figured adding anti-leak measures to every one of them is free insurance. Any downside?**

There is a cost, so it deserves a decision for each prompt. A prompt leak is the exposure of information contained in your prompt. A reference answer in the Claude Cookbook's guide on retrieval augmented generation, published in July 2024, names two factors to weigh. The first is the risk of a leak, meaning the chance that sensitive information gets out. The second is the impact on model performance, because leak protection adds complexity. Deciding whether to protect a given Claude prompt means balancing those two: how much a leak would matter against what the added complexity does to performance.